**What is the Sonatype Guide plugin in the Claude marketplace?**

Sonatype Guide is a plugin that links Claude Code to Sonatype's software supply chain intelligence platform. The connection runs over MCP, and the plugin's purpose is dependency security analysis, meaning examination of the open-source packages that a project relies on. Its listing describes it as a "Sonatype Guide MCP server for software supply chain intelligence and dependency security analysis." With the plugin installed, a developer working in Claude Code can draw on Sonatype's platform to scan dependencies for known vulnerabilities and to get version recommendations.